When session calls succeed on the Claude API but memory store calls return 400, one possible cause is a doubled beta header. Code that sets beta headers explicitly may already send `managed-agents-2026-04-01`, which Claude Managed Agents session endpoints use, and then append the memory header for store calls. Memory stores, the beta feature for memory that outlasts a session, reject that combination. The fix is a swap: on memory store calls, remove `managed-agents-2026-04-01` and send `agent-memory-2026-07-22` in its place.